**When did Anthropic announce its Usage and Cost Analytics API, and who is it for?**

Anthropic announced the Usage and Cost Analytics API in the Claude changelog on October 29, 2026, marking it as available in beta. The changelog entry lists two account types for it, Enterprise and API. The API reports how many tokens an organization has used and what that usage cost, covering both Claude Console and Claude Enterprise organizations. At the time of that announcement the API carried the Beta label, so any description of it as of October 29, 2026 refers to a beta release.